**Q: I'm new to the Anthropic Go SDK. Where do organization-wide things like connectors and telemetry destinations live? I only know `client.Messages`.**

They sit under `client.Beta.Organization` in anthropic-sdk-go, and they are beta resources. That branch includes `Academy`, `Connectors`, `ConnectorRequests`, `ConnectorRequestBlocks` and `TelemetryDestinations`. The methods of these five resources take a `context.Context` as their first argument, and they call endpoints whose paths begin with `/v1/organizations/`. For example, listing connectors sends GET /v1/organizations/connectors:

```go
// client is your SDK client; ctx is a context.Context
var params anthropic.BetaOrganizationConnectorListParams
page, err := client.Beta.Organization.Connectors.List(ctx, params)
```

The type names reflect the beta status as well. Parameter types start with `anthropic.BetaOrganization`, and result types include `anthropic.BetaConnector` and `anthropic.BetaTelemetryDestination`.